A physical therapist planning to open her own clinic gets a launch plan from Claude. She'd like help spotting its weak points but isn't sure what kinds of weakness to look for.

The discernment-nudge skill in Anthropic's anthropics/skills repository has Claude close such an answer with a "nudge" of two or three follow-up questions, and says each question should do one of three things. It can point at a fact or figure in the answer and ask how to check it or how it compares to the user's own data. It can point at a reasoning step or assumption and invite the user to probe it. Or it can point at missing context the answer had to guess at. These match the three habits the skill aims to model: checking facts, questioning reasoning and noticing missing context.